In a Zoom Meeting SDK app on Android, joining comes third. SDK initialization and event handler registration happen first, and authentication of the SDK session or token follows. Only then does the app join or start the meeting or webinar, using credentials that fit the user's role, after which it handles in-meeting events and updates to network and media state. The Meeting SDK Android 5-Minute Preflight Runbook in the partner-built Zoom plugin for Claude prescribes this sequence.